**What kind of work is Claude Cowork actually meant for? I already use regular chat for questions.**

Claude Cowork is built for complex, multi-step work that benefits from access to your files and from extended execution time. It uses the same agentic architecture as Claude Code, with no terminal, so you describe an outcome and Claude carries out the steps.

Typical jobs fall into four groups: file and document management (organizing folders, renaming files), research and analysis (combining sources into a report), document creation (spreadsheets, slide decks, reports), and data analysis (statistics, charts, cleaning datasets). Cowork is available on paid plans: Pro, Max, Ultra, Team, and Enterprise. Multi-step tasks use more of your usage than a quick question does.